The signer accepted for a Claude Enterprise MCP tunnel release is the `publish.yml` workflow on the `main` branch of `anthropics/mcp-gateway` or `anthropics/tunnel` on GitHub, with `https://token.actions.githubusercontent.com` as the issuer. An operator passes both to cosign, which must be version 3 or newer:

```bash
set -- \
  --certificate-identity-regexp '^https://github\.com/anthropics/(mcp-gateway|tunnel)/\.github/workflows/publish\.yml@refs/heads/main$' \
  --certificate-oidc-issuer https://token.actions.githubusercontent.com
```

Here `set --` stores the flags so that later cosign commands can reuse them as `"$@"`. Should the identity ever change, look on the MCP tunnel releases page for the replacement `--certificate-identity-regexp` value.